**carta-co-investors**

The `carta-co-investors` skill, part of the Carta Investors plugin on the Claude marketplace, produces an interactive co-investor report. It draws on Carta SPA data and cap table data, and the report has clickable portfolio drill-downs. The skill is meant for co-investor analysis, and also for questions about who invested in a specific portfolio company.